`claude plugin validate` checks a Claude Code plugin's `.mcp.json`, the file at the plugin root that declares MCP servers. Any server entry that Claude Code would drop at load time is reported as an error. This check requires Claude Code v2.1.281 or later. Run it in your shell from the plugin directory:

```bash
claude plugin validate .
```